Moving a genealogy research helper from resending full history to continuing message threads changed one thing nobody predicted. Conversations that used to stay on the backup model after a decline no longer did.

The earlier behavior came from sticky routing, part of server-side fallback, which retries a refused request on another model. After a fallback model answers, sticky routing sends later matching requests that set `fallbacks` directly to it, and the requested model isn't run or billed. A request that continues a message thread is outside this: it never starts sticky routing and never uses it.

The helper's cost and rate limit planning for threaded turns should therefore not count on that shortcut, since each attempt that runs counts against its own model's limits. Server-side fallback is in beta (`server-side-fallback-2026-07-01`) on the Claude API and Claude Models on Google Cloud (Anthropic managed).